**Decision guide: which file tools should a local MCP server expose?**

This guide follows the security reference of `build-mcpb`, the skill in Anthropic's `mcp-server-dev` plugin that packages local MCP servers. The reference assumes that tool inputs are untrusted even when they come from an AI the user trusts, since a prompt-injected web page can lead Claude to call something like `delete_file` with an unintended path.

**Does the workflow only need to look at data?** Most workflows do, according to the reference, so read-only is the default. A read-only tool cannot be weaponized into data loss, whatever arguments Claude is tricked into passing. Mark each read tool with the annotation `readOnlyHint: true`.

**Does it need to write?** Make writing a tool of its own instead of a mode of the read tool, and give it separate scrutiny. A tool that overwrites data should carry `destructiveHint: true`.

**Does it need to delete?** Consider leaving that tool out. If it does ship, it also gets `destructiveHint: true`.

The reference summarizes the split this way:

```
list_files   ← safe to call freely
read_file    ← safe to call freely
write_file   ← separate tool, separate scrutiny
delete_file  ← consider not shipping this at all
```

**Why set the annotations?** Hosts surface them in their permission UI, auto-approving reads and showing a confirm dialog for destructive calls.

**Should the server ask the user as well?** For a server that ships write or delete tools, the reference suggests considering an explicit confirmation, so that the user approves each destructive call. There are two routes: elicitation, described in the `build-mcp-server` skill's `references/elicitation.md`, or a confirmation widget, which the `build-mcp-app` skill covers.